**`deniedMcpServers` name entries and claude.ai connectors**

`deniedMcpServers` is Claude Code's deny list for MCP (Model Context Protocol) servers, and it can deny by name or by URL. Claude Code 2.1.330, released November 20, 2026, changed what a name entry does for claude.ai connectors: it hides only the connector with that name and leaves other connectors at the same URL alone. To block every connector at that address, deny the exact URL.